Threshold compaction, the Claude Messages API beta (`compact-2026-01-12`) that replaces older context with a summary when input reaches a token trigger, affects prompt caching each time it runs. The summary is fresh content, so it has to be written to the cache. If the request has no additional cache breakpoints, a cached system prompt is invalidated as well and gets re-cached together with the summary.